Your agent consults a reference checklist held in memory, and every tool call in the session has to see the original text. On a self-hosted Claude Managed Agents sandbox, you get that by mounting the `/mnt/memory/` path read-only or by turning off the agent's `bash` tool, which could otherwise rewrite the local file. One of these steps is needed on top of the memory store's `read_only` setting, whose protection covers upload alone.